Drawing the architecture diagram for a retail shelf-planning tool, a developer reaches the box for the model and stops. The app reaches Claude through Microsoft Foundry, and she isn't sure whose infrastructure label belongs on that box.

For Claude Fable 5.2 in Claude in Microsoft Foundry, the label is Anthropic: the model is offered on Anthropic infrastructure, under the ID `claude-fable-5-2`. Claude Mythos 5.2 is offered there the same way, on Anthropic infrastructure as `claude-mythos-5-2`, but only to organizations verified through Anthropic's verification programs.

One related ID is worth noting on the diagram. Fast mode for Claude Fable 5.2 on Claude in Microsoft Foundry is available in Messages API requests for deployments hosted on Anthropic, and it has its own model ID, `claude-fable-5-2-fast`.